**Why does `messages.count_tokens()` list `output_format` but refuse my dict?** On `anthropic` 1.x (Python) the parameter is right there, while the beta version doesn't have it at all. Bug?

It's intended. The dict form of `output_format` breaks in two different ways in 1.x, depending on the method.

On `beta.messages.create()`, `beta.messages.count_tokens()` and batch params, the parameter has been removed outright.

On `messages.stream()`, `beta.messages.stream()` and `messages.count_tokens()`, the parameter remains because it still takes a type, meaning a Pydantic model or class. These methods accepted a dict as well on 0.x, and now raise `TypeError` for one.

The repair is identical in both groups: send the dict as `output_config={"format": {...}}`, merged into any `output_config` the call already passes.